Vaisala Xweather, listed as a plugin in the Claude marketplace, includes three historical tools: `xweather_get_historical_hail`, `xweather_get_historical_lightning_strikes` and `xweather_get_historical_tropical_cyclones`. As the names indicate, they concern past hail, past lightning strikes and past tropical cyclones. Each carries the word `historical` after the prefix `xweather_get_` that all of the plugin's tools share.